# Packing list for a `tools` entry: discard, rename, relocate

Claude's computer use tool gives the model screenshot, mouse and keyboard control of a desktop that your application runs. When a Claude API request moves from the beta versions `computer_20251124` or `computer_20250124` to `computer_toolset_20260801`, each old request setting has a definite fate.

| Old setting | Fate |
| --- | --- |
| `computer-use-2025-11-24` or `computer-use-2025-01-24` beta header | Discard |
| SDK beta setting: `betas` (C# and Go: `Betas`; Java: `.addBeta()`; Rust: `.add_beta()`) | Discard, and call the Messages API on the standard client, outside the beta namespace |
| `type` | Rename to `computer_toolset_20260801` |
| `name`, `display_width_px`, `display_height_px`, `display_number`, `enable_zoom` | Discard, because the toolset rejects every one of them |
| `defer_loading` on the entry | Relocate into `configs`, with the same value on each enabled member |
| `fine-grained-tool-streaming-2025-05-14` header | Replace with `eager_input_streaming: true` on each user-defined tool that needs it |

A member is one action in the toolset, such as `left_click` or `zoom`.

Two rows have a consequence that the table does not show. Deleting `enable_zoom` reverses a default: the old field was `false` unless set, while the toolset starts with zoom on. An environment with no zoom implementation keeps the earlier behavior with this entry:

```json
{
  "type": "computer_toolset_20260801",
  "configs": {
    "zoom": { "enabled": false }
  }
}
```

Dropping `configs` altogether allows Claude to zoom, and the application then has to implement that action.

The streaming row can go wrong in two directions. Sending the old header together with the toolset produces a 400 error. Removing the header and forgetting `eager_input_streaming` produces no error at all, and fine-grained streaming is simply off.